**Claude replies but has lost the channel's memory**

Claude can respond in a long-standing Slack channel without the memory it once kept there, while the channel shows up in Claude Tag under a different ID and carries no settings of its own. That combination follows a channel removal. The removed channel inherited an on value, for instance from its workspace, and the next mention of Claude set it up afresh. Claude Enterprise organizations that remove channels with the beta Claude Tag API should expect this wherever the inherited value is on.